An archivist, Owen, has a 450-page scanned ledger saved as a PDF. He had been cutting such files into batches of a hundred pages for Claude and wonders whether he still has to.

With general availability of the 1M-token context window for Claude Opus 4.6 and Claude Sonnet 4.6, Anthropic raised the media limit per request sixfold. A request can carry up to 600 images or PDF pages, up from 100. At 450 pages, Owen's ledger is under the new limit, whereas the old one meant five batches.

He should check where his requests go. At the announcement, Anthropic listed the expanded media limit as available on the Claude Platform natively, Microsoft Foundry, and Google Cloud's Vertex AI. A file longer than 600 pages still exceeds the limit for one request.